Three handling rules in the `onboarding` skill of Anthropic's Claude for Manufacturing plugin come from the shared file `shared/replies.md`. First, a record that Claude hands to another skill is saved and summarised, never pasted into the conversation as raw YAML. Second, memory blocks are written in the place where the plant's memory lives. Third, when an approval needs a name, Claude asks the person for it and does not take it from the account.